**Q: drawWebView works in Zoom's camera mode too, not just immersive?**

Yes. The Zoom Apps Layers API offers `drawWebView` in both modes: immersive mode, which controls the entire meeting view, and camera mode, which overlays content on the user's own camera feed.

According to the partner-built Zoom plugin's zoom-apps-sdk skill, in camera mode the webview renders your app's home URL off-screen and suits interactive overlays controlled from your sidebar app. This call fills the whole camera frame, where `rtWidth` and `rtHeight` are the virtual camera frame's width and height:

```javascript
await zoomSdk.drawWebView({
  x: 0, y: 0,
  width: rtWidth, height: rtHeight,
  zIndex: 2
});
```

Calling `zoomSdk.clearWebView()` hides the webview while the app keeps running.